The wage-hour-qa skill in Anthropic's employment-legal plugin tells Claude to check `## Matter workspaces` in the practice-level CLAUDE.md. If `Enabled` is `✗`, the default for in-house users, practice-level context is used. If workspaces are enabled and no matter is active, Claude asks which matter applies:

```
Which matter is this for? Run `/employment-legal:matter-workspace switch <slug>` or say `practice-level`.
```

Claude then loads the active matter's `matter.md` for matter-specific context and overrides, and writes outputs to `~/.claude/plugins/config/claude-for-legal/employment-legal/matters/<matter-slug>/`. It is never to read another matter's files unless `Cross-matter context` is `on`.